A business owner may want prospecting to run through a tool that is neither connected nor among the listed ones. The route Claude proposes is `build-connector`, which looks in the connector directory before anything else, turns to Zapier if the tool is not there, and does not hand-build against a raw API. The newly linked tool then counts as one more optional connector and must pass the existing approval gates. This provision is part of grow-pipeline in Anthropic's small-business plugin.